`Turn`, the transcript entry type in the hillclimb state schema (v2) used for eval reports, has three optional fields beyond its required `role` and `content`.

```ts
name?:        string,
thinking?:    string,
attachments?: Attachment[],
```

The `name` field gives the tool name on `tool_call` and `tool_result` turns. The `thinking` field holds the assistant's extended thinking, which the report shows as collapsible text. The `attachments` field is an array of `Attachment` objects, each pointing to an artifact such as an image or file through its `ref`.